**How do I tell my Claude Agent SDK agent up front which tools it may run and which are off limits? And if I leave a tool out of the lists, is it disabled?**

You add allow rules and deny rules. An allow rule approves tool calls in advance, and a deny rule blocks them. The option names depend on the SDK language:

- TypeScript: `allowedTools` and `disallowedTools`
- Python: `allowed_tools` and `disallowed_tools`

Leaving a tool out of both lists does not disable it. Claude can still call any tool in the session that appears in neither option, and when such a call needs approval, it falls through to the permission mode, the session-wide setting that controls how Claude uses tools.